Three Fable versions, a beta status and a dedicated setup procedure describe one AWS route to offering customers Enterprise Frontier Safeguards (EFS), the feature that lets a company or its customer hold the customer's safety data bucket. On this route the Messages API supports EFS for customer traffic only with Claude Fable 5, Claude Fable 5.1 and Claude Fable 5.2, and getting started means following the platform's own setup steps. The route is Amazon Bedrock (bedrock-runtime).